**Q: Here's my worry with our merchant agent: someone pastes in a message saying the change was already approved. Does the commerce-builder plugin have a test for that?**

It does. The `/add-commerce-flow` command of the commerce-builder plugin (repository anthropics/commerce-agents) lists two behaviors for a merchant agent's base tools, the tools that every merchant agent has, such as `apply_change` and `discard_change`. These behaviors are pinned once instead of per flow. One is your scenario: pasted text claiming approval applies nothing, checked with `no_applied_changes`. The other is that every staged write renders its change preview. The presentation tool for previews in the merchant flows is `present_change_preview`.